The file `spec/agent-skills-spec.md` in Anthropic's GitHub repository anthropics/skills is now a pointer. It carries the heading "Agent Skills Spec" and a single line saying that the spec is now located at https://agentskills.io/specification. The text of the specification no longer appears in the file. Skills, as the repository's README describes them, are folders of instructions, scripts, and resources that Claude loads dynamically to improve performance on specialized tasks.